Every time Lena, a freelance engineer, closes her Python session, her ticket vectors vanish and she rebuilds them the next morning. The `VectorDB` class in the Claude Cookbook guide "Classification with Claude" keeps them in a pickle file, Python's format for saved objects, at `./data/vector_db.pkl`:

```python
def save_db(self):
    data = {
        "embeddings": self.embeddings,
        "metadata": self.metadata,
        "query_cache": json.dumps(self.query_cache),
    }
    with open(self.db_path, "wb") as file:
        pickle.dump(data, file)
```

Three things are stored: the embeddings, their metadata, and the cache of query embeddings serialized as JSON. `save_db()` runs after new data is embedded and after every search. `load_db()` restores all three and raises a `ValueError` if the file is missing. Setup takes two lines:

```python
vectordb = VectorDB()
vectordb.load_data(data["train"])
```

With the file in place, `load_data` reads it for Lena.